Greenhouse controllers are reconfigured in two steps: save the new settings file, then restart the unit. A developer at a horticulture supplier gets both requests in a single Claude Messages API response and wonders whether running them one after the other, and quitting on an error, breaks a rule.

It doesn't. For custom tools, the API prescribes no order for parallel tool calls, meaning several `tool_use` blocks in one assistant turn. Where tools have ordering dependencies, executing the batch sequentially and stopping at the first failure is a valid strategy. One obligation remains: each call left unrun still needs its own `tool_result`, matched by `tool_use_id` and flagged `is_error: true`, in the same user message as the other results.

```json
{
  "type": "tool_result",
  "tool_use_id": "toolu_02",
  "is_error": true,
  "content": "Not executed: the preceding write_file call failed."
}
```